**Claude Security API**

The Claude Security API pulls findings out of Claude Security and into a team's ticketing, vulnerability management, and reporting tools, and it lets the team resolve those findings from there. A finding is a vulnerability that Claude has reported in a scanned repository. As a result, triage and status live alongside everything else the team uses. Using the API starts with creating a personal access token in Claude Security settings. Claude Security itself is in beta for Claude Enterprise accounts.